Lift operators at a ski resort use one Slack channel for quick radio-style updates, and they have asked for Claude to stop replying there. The resort's developer plans to delete the channel from Claude Tag and consider the matter closed.

Removal is the wrong tool for this. A removed channel has no settings of its own, so it inherits whether Claude is on from elsewhere, such as its Slack workspace. If that inherited value is on, Claude answers the next time someone mentions it. The removal would also have deleted the channel's sessions and memory for good.

The developer should change the channel's settings instead. In the Claude Tag API, a beta available only to Claude Enterprise organizations, that means finding the channel's `slch_` ID and setting `enabled` (`Enabled` in the C# and Go SDKs) to `false`, then leaving the channel in place.